**My cached hash keeps getting rejected**

*At startup I store each memory's `content_sha256`, then use it hours later when updating a Claude Managed Agents memory. Now I see `409 memory_precondition_failed_error`. Is the hash format wrong?*

The error reports a mismatch: the `content_sha256` precondition you gave `memory_stores.memories.update` does not match the memory's current state. A hash captured hours ago goes stale if another writer changes the content in the meantime. Recover by reading the memory again and retrying against what you get back. In Python:

```python
fresh = client.beta.memory_stores.memories.retrieve(memory_id, memory_store_id=store.id)
client.beta.memory_stores.memories.update(
    fresh.id,
    memory_store_id=store.id,
    content=fresh.content + "\nReviewed.",
    precondition={"type": "content_sha256", "content_sha256": fresh.content_sha256},
)
```

Build the new text from `fresh.content` so the other change survives. This API is in public beta under `agent-memory-2026-07-22`, which the SDK sends automatically.